Hana, a graduate student, keeps her thesis analysis scripts in one folder and wants to know what Claude Code can reach when she opens it for the first time. The answer depends on where her terminal is when she launches it.

By default, Claude Code gives Claude access to the files in the directory where it was started. That folder is called the session's primary working directory. If Hana starts Claude Code inside her analysis folder, those scripts are the files Claude has access to.

The primary working directory stays the same until the session moves to a new one, which happens, for example, when she runs `/cd` or works in a worktree. To reach a second folder alongside the first, she can add it with `--add-dir <path>` at startup or `/add-dir` during the session.